Whether people on a Claude Team or Enterprise plan may share Claude Docs by link is a decision that belongs to the organization's Owners. Anthropic's changelog entry of Dec 14, 2026 says that Owners make this choice about the "Anyone with the link" option in Organization settings > Artifacts, where the relevant control is called External sharing.